**Running the workflow locally as an integration test**

Exercising a GitHub Action workflow on a developer's own machine, using Docker, is the job of the script `./test-local.sh`. It depends on `ANTHROPIC_API_KEY` being set, and it installs `act` when that tool is missing. On macOS, that installation needs Homebrew. The script serves as the integration test for Claude Code Base Action, the GitHub Action for running Claude Code in workflows. Unit tests for the same project are separate and are started with `bun test`.